The `MountPath` field of `anthropic.BetaManagedAgentsGitHubRepositoryResourceParams`, a beta type in the Anthropic Go SDK, decides where a GitHub repository appears in a Claude Managed Agents session. Its value is wrapped in the `anthropic.String` helper. That makes it differ from its siblings `URL` and `AuthorizationToken`, which take plain string values.

```go
repo := &anthropic.BetaManagedAgentsGitHubRepositoryResourceParams{
    URL:                "https://github.com/org/repo",
    MountPath:          anthropic.String("/workspace/repo"),
    AuthorizationToken: "ghp_your_github_token",
}
```